Working on a remote build machine, an engineer approved the company's ticket lookup tool again in every new coding session. After an update, the approval seemed to stick, and her administrator wanted to know whether that could be switched off.

Claude Desktop v20.10192.0 (2026-12-29) changed "Always allow" in Code sessions over SSH for third-party (3P) deployments. For tools of `managedMcpServers`, the MCP servers that the organization provides, the choice could last for later sessions on that host. The engineer picks "Always allow" for the tool, and later sessions on the same SSH host can keep the permission. An administrator who doesn't want it to carry over sets `mcpPersistentAlwaysAllowEnabled` to `false`, which prevented "Always allow" from lasting into later sessions there.